A Claude Project can hold the materials that keep contract reviews consistent. The user uploads their contract standards, deal-breakers, and review criteria to the project one time. Claude remembers them for every future contract review within that project, so the user doesn't have to explain them again. A Project is the Claude feature for storing context and instructions that apply across its chats.